**A conversation about a market briefing tool built on Claude Opus 4.8**

Two engineers were looking at traces from a tool that writes competitor briefings through the Claude API. It ran at `medium` effort and had web search tools available.

"It barely searches," said Priya. "Did we choose the wrong model?"

Tomas didn't think so. Knowledge work is one of the particular strengths of Claude Opus 4.8, he said, alongside long-horizon agentic work, vision, and memory tasks. What she was seeing was a tendency of this model: Claude Opus 4.8 favors reasoning over tool calls, and in most cases that produces better results.

"A briefing needs searches, though. How do we get more of them?"

"There are two levers," he answered. "The first is effort, the parameter that trades intelligence against token spend. Raising it increases tool usage, especially in knowledge work. At `high` or `xhigh`, Claude Opus 4.8 shows substantially more tool usage in agentic search and in coding. The second is the prompt. We tell it explicitly when and how to use its tools, and since web search is what it skips, we describe clearly why it should search and how."

Priya opened a briefing that compared four pricing strategies in a thin paragraph. "The analysis is underdone as well. Should I write a prompt telling it to think harder?"

"Not as the first step. With a hard workload that under-thinks at `medium`, you raise effort first. Prompting for thinking directly is what you do if you need finer control."

They moved the tool to `high` and added a paragraph on web search to the prompt.